**Four misconceptions about planning an eval run on Claude**

An eval runs a Claude-powered app over a set of test cases and grades the outputs. A pilot is a trial run of M of those N cases. Each belief below leads to a wrong forecast or a wrong conclusion.

*"Last month's logs already show what a case costs."* Surveys of historical logs, like dataset medians, are routinely off by 2-4×. They do not reflect the mode flags, the cache state, the agentic turn count or the retries that the eval actually runs. The `usage` values on the pilot's rows are the only basis for a cost projection.

*"Input and output tokens are the whole bill."* Every `usage` field has a price. Base input and output go at the model's listed rate, cache writes cost 1.25× the input price, and cache reads have a rate that differs by model. The price list matters too: an app on Bedrock, Vertex or another provider is costed from that provider's rate card, since first-party Claude API pricing may not apply there.

*"It feels like about ten minutes."* Duration is never estimated by intuition. Time the pilot end-to-end and scale it: `(pilot wall-clock) × (N cases / M pilot cases)`. A hypothetical 6-minute pilot of 10 cases projects to 72 minutes for 120 cases.

*"A score is a score, whichever cases produced it."* When an eval is trimmed to its K most discriminating cases, each improvement round runs those K, and the full set runs just twice: once on the baseline and once on the winner, as confirmation. The K-case subset and the full set are different populations, so a number from one never belongs in a comparison with a number from the other.